**Q: Terraform is waiting at `Enter a value:` on my first apply of the Claude customer-owned storage file for Google Cloud. Anything to check before I type yes?**

Check the plan summary. On the first apply of `customer-bucket-setup-gcs.tf`, the setup file for Enterprise Frontier Safeguards (beta) customer-owned storage, type `yes` only when you see this line:

```
Plan: 42 to add, 0 to change, 0 to destroy.
```

For any other plan, answer `no`. Download the file from the Claude Console again, overwriting the old copy, and rerun both `terraform init` and `terraform apply`. Should the plan still differ after the fresh download, contact your Anthropic account team.